**If the Claude Science desktop app runs locally, does a PDF that Claude reads ever leave my machine?**

Its contents do. Every time Claude responds, the Claude Science desktop app sends Anthropic a request carrying the conversation so far. That includes your prompts, the contents of files Claude has read (PDFs included), code and command output, connector results, images Claude is shown, and recalled memory facts. The request travels over TLS, signed in with your Claude account. Anthropic keeps these requests as model-call logs. Running on your own computer describes where the app and its data folder live, while the Claude models are provided by Anthropic. The standalone app has closed, and Claude Science is now in Claude.